**Keeping a server's tool list fixed during an evaluation**

Oleksandr is scoring an agent over hundreds of runs, while another team keeps adding tools to the shared MCP (Model Context Protocol) server. He needs each run to see the same list.

In the Claude beta Messages API, the optional `tools` array of an `mcp_toolset` pins the server's tool listing. When it is present, the server is not asked for its tools before sampling. Exactly these entries, with the toolset's `default_config` defaults and `configs` per-tool overrides applied, are the toolset's tools.

He copies the array from the `mcp_tool_listing` block of an earlier response, which holds the listing the server returned then:

```json
{
  "type": "mcp_toolset",
  "mcp_server_name": "tickets",
  "tools": [
    {"name": "get_ticket", "input_schema": {"type": "object"}}
  ]
}
```

A tool that the other team adds later stays outside the toolset until Oleksandr updates the pinned array.